Each request from a self-hosted Claude Managed Agents (beta) worker is validated against revocation. For a team responding to a suspected leak, the practical result is quick: once you revoke the credential, the following call made with it by the worker, the process that claims work items from the environment's queue, no longer works. The credential this applies to is the environment service key, `ANTHROPIC_ENVIRONMENT_KEY`, and a suspected leak calls for revoking it and generating a replacement immediately.